**Handoff note: taking over the weekly report agent on Claude Managed Agents (beta)**

Welcome. These are the points I had to learn while owning this scheduled deployment.

**Budgets.** Test sessions that you create by hand need a budget from the start, because one cannot be added to a session created without it. Do not remove a cap just to get past it either, since that session can never be capped again. The amount goes in `max_list_cost.amount` (our Go service writes `MaxListCost.Amount`, as C# does; Java and PHP use `maxListCost.amount`). It is a string of whole US cents, so our `"300"` is $3.00 USD at public list prices. Expect occasional overruns: in-progress requests can complete and their tool calls still run.

**Stopping a bad run.** Send `user.interrupt` alone, then pause the deployment so that the schedule starts nothing new. Tell the team, because a paused deployment still allows manual runs. Archive the deployment only to retire the schedule, as that is permanent.

**Workflow runs.** An interrupt ends none of them. If any are open, also send a `user.message` asking the agent to stop them.

**Cleanup.** Archive and delete are unavailable while a session is running, so wait for `idle`. Archiving retains the history and blocks new events. Deleting permanently removes the record, events and sandbox.

**Your access.** We use IP allowlisting (beta, first-party Claude API only for Managed Agents), and it covers the entire organization. From an unlisted address you lose both the covered endpoints and the Claude Console. Whenever an organization admin saves the list, it needs every public IPv4 and IPv6 address or range from all of our networks. Your home or mobile address can change without notice, so do not count on it.